Claude 3.5 Sonnet was the best performer in the Promptfoo run recorded for the Claude Cookbook guide "Summarization with Claude" (August 7, 2024), where it was compared with Claude 3 Haiku on summarizing legal documents. It reached a 66% pass rate across all evals and failed only 3 tests out of 45. The scoring was strict: one failed test was enough for a prompt to be deemed a fail. Both models are older ones, and the evaluation data was notional.